From its office in Lisbon, a startup sells a Claude-powered surf-school booking helper. Its newest customer is a school in California, stored in the database as `school-311`. When registering the school with Anthropic, the developer wonders whose location to enter and whether her database key is acceptable.

Both answers sit in `external_user_details` on the Claude Platform user profile, the record for one end customer. `country` means the end customer's country, not the developer's. `reference_id` takes her own stable identifier for the end customer, so the database key fits. It doesn't have to be unique among her user profiles.

In the Python SDK:

```python
import anthropic

client = anthropic.Anthropic()

profile = client.user_profiles.create(
    external_user_details={"reference_id": "school-311", "country": "US"},
)

print(profile.id)
```